**Short-lived tokens for Claude Code plugin catalog and archive fetches**

Fetching a plugin catalog or a same-origin archive can call for HTTP headers minted on the spot, a short-lived token being one example. From version 2.1.238, released August 20, 2026, Claude Code could run a command to produce them. When that command belongs to a catalog entry, it is displayed first and executes only during an install or update of that plugin; `claude plugin update` and `claude plugin install` prompt `[y/N]`, and `-y` skips the question. The field holding the command, on a catalog entry or a url marketplace, is `headersHelper`.